**Q: I heard a Salesforce Composite call holds 25 subrequests, but that they can't all be queries. True?**

True. Per the `salesforce-api` skill reference in Anthropic's `claude-tag-plugins` repository, a Composite request, sent to `POST /composite` to bundle several subrequests that can reference each other's results, accepts at most 25 subrequests. No more than 5 of those may be query or sObject-collections subrequests. A call with 6 queries would therefore be over the limit even though it is far below 25. Composite Collections, the `/composite/sobjects` endpoints that create, update or delete many records in one call, have their own cap of 200 records.